Argo CD and applied `helm template` output offer no protection against one mistake with Claude Enterprise MCP tunnels: deploying Helm chart 3 over a research preview install of chart 2. With either method, nothing stops chart 3 from replacing that install. Don't deploy chart 3 there. While preparing an upgrade, check the install that you name against the earlier versions before going further.